**User profiles with Claude in Java**

*First week with the Anthropic Java SDK. How do I make a user profile and then tell a Claude request to use it?*

There are two steps, and neither needs the beta client, because user profiles are non-beta in the Claude API Java SDK.

First, manage the profiles through `client.userProfiles()`. Call `.create(...)` to make one, `.retrieve(id)` to fetch one by its id, and `.list()` to see the existing ones.

Second, take the profile id that comes back and set it while building `MessageCreateParams`, the request type for messages:

```java
.userProfileId(id)
```

Import `MessageCreateParams` from `com.anthropic.models.messages` and send the request with `client.messages()`.